Priya, an operations analyst, is trying to find out what her company decided about a supplier last spring. She opens one internal system after another, runs the same keywords in each, and pastes whatever she finds into a chat with Claude so it can piece the story together.

In a Claude Enterprise deployment, the feature built for this job is Enterprise Search. It searches across the organizational data sources that are connected to Claude, and the search runs inside Claude itself. Priya can stay in one place and look through those sources there, without visiting each tool in turn. The scope is the set of connected sources, so the systems she wants covered have to be among the ones her organization has connected to Claude.